**Finding and disabling a superseded environment key**

Shutting off an old environment key on a self-hosted Claude Managed Agents server takes the key's ID, a value such as `etok_01AbCdEfGhIjKlMnOpQrStUv`. List the environment's keys to find it, confirm that every worker has moved to the newer key, and only then revoke. Both commands read the piped server API key. The address below assumes a running port-forward to the server. The admin CLI commands are `list-keys` and `revoke-key`:

```bash
echo "$ANTHROPIC_API_KEY" | ./cma-server-admin list-keys \
  -base-url http://127.0.0.1:8400 -env <environment-id> -key-file -

echo "$ANTHROPIC_API_KEY" | ./cma-server-admin revoke-key \
  -base-url http://127.0.0.1:8400 -env <environment-id> \
  -key-id <key-id> -key-file -
```